**Q: First time writing a system prompt. Claude Opus 5 turns simple questions into essays with lots of caveats. What do I put in, and where?**

A short conciseness instruction is effective on Claude Opus 5. This one suits a user-facing, multi-turn product:

```text
Keep responses focused, brief, and concise. Keep disclaimers and caveats short, and spend most of the response on the main answer. When asked to explain something, give a high-level summary unless an in-depth explanation is specifically requested.
```

It addresses both of your complaints: caveats stay short, and explanations default to a summary unless the user asks for depth.

If your system prompt grows long, keep that instruction and pair it with a short reminder near the end of the prompt:

```text
<tone_preference>
Keep outputs reasonably concise.
</tone_preference>
```